# How to request a competitive brief with the Marketing plugin

These steps apply to the competitive-brief skill in the Marketing plugin of Anthropic's knowledge-work-plugins repository.

**1. Install the plugin.**

```bash
claude plugin marketplace add anthropics/knowledge-work-plugins
claude plugin install marketing@knowledge-work-plugins
```

**2. Trigger the skill.** Run `/competitive-brief`, whose argument hint reads "<competitor or market segment>". Asking for competitor research, a market comparison or a competitive analysis works as a trigger too.

**3. Name the competitors.** Supply one name or several. The skill treats this as its only mandatory input.

**4. Describe your own business if you can.** The skill recommends, without requiring, that you say what you sell and who buys it, how you position it or what value you propose, and which differentiators you want emphasized.

**5. Pick focus areas or leave them open.** Six are offered:

- Messaging and positioning
- Product and feature comparison
- Content and thought leadership strategy
- Recent announcements and news
- Pricing and packaging (if publicly available)
- Market presence and audience

When you choose none, the skill instructs Claude to cover all six.

**6. Let the research run.** The skill directs Claude to use web search on every competitor in five areas. The company website supplies homepage messaging along with the product, about and pricing pages. Recent news covers press releases, funding announcements, product launches and partnerships from the last 6 months. Content strategy takes in blog topics, resource types, social media presence, webinars and podcasts. Review sites and comparisons bring third-party comparisons, analyst mentions and customer review themes. The fifth area, job postings, is optional.